An agent that needs more capabilities can gain them from a pre-built agent toolset and from MCP tools. For Claude Managed Agents, currently in beta, a developer working visually makes this selection while configuring the agent and before writing code. The setting appears under Tools in the agent builder of the Claude Console, where a test session can then show whether the selection behaves as expected.